A reporting job that calls the Compliance API for Security posture results, one organization at a time, gets 404 for any organization that is not on Claude Enterprise. Searching the Activity Feed for that organization's Security posture events finds none either, because they are never recorded. The same two outcomes apply to a Claude Console organization. The plan or organization type is one cause of this 404; a turned-off Security posture page is another.